**Is there a Code w/ Claude talk about growing an engineering team from tiny to large while using Claude Code?**

Yes. Code w/ Claude 2026 includes a session titled "From one person to 80: Scaling a hypergrowth engineering org with Claude Code." Its subject is Base44, a company that started with a single engineer, and how it scaled its engineering organization with Claude Code. The session's description says the talk goes deep on the patterns Base44 used at each phase of that growth, and on a principle called "elegant simplicity" that shaped the architecture. A recording of the session is offered on its page at claude.com.